"I know my topic, but I don't know what to type," says a high school junior preparing for a tournament round on school uniforms. He wants something he can spar with, and his first vague attempt only asked for help with debating.

A request to Claude for a debate practice simulator has four ingredients. First, he states the debate topic. Second, he lists any arguments he has already run into, such as the points his teammates raised in practice. Third, he asks Claude to create an interactive simulator, which Claude builds as an artifact, an interactive tool he can practice in. Fourth, he specifies that he wants performance feedback after each round. For example: "My topic is school uniforms. I've heard the cost and equality arguments. Create an interactive simulator and give me performance feedback after each round."